**`agent_id` on `SDKUserMessage` (TypeScript Agent SDK)**

`agent_id` is an optional string that identifies the subagent behind a message. On the user message type `SDKUserMessage`, it appears when a subagent produces the message, for example the `tool_result` for one of that subagent's own tool calls. The field is the same one defined on `SDKAssistantMessage`, where it equals the `task_id` on the subagent's `task_started` and other task events. It requires Agent SDK v0.3.292 or later.

```typescript
function isFromSubagent(message: SDKUserMessage): boolean {
  return message.agent_id !== undefined;
}
```